**Worked example: defining an AI job before the pilot**

The guide that Anthropic wrote with Accenture, introduced in the article "Deploying AI from pilot to production", arranges seven considerations in the chronological order in which they are to be settled. Some come before the pilot begins, some during the pilot phase, and some in production.

Among its tools is a four-part definition of the job the AI will do: user, task, output and a measurable quality threshold. Suppose a company wants AI to help its support staff. This case is a hypothetical illustration, and the entries below are not taken from the guide.

- **User:** a support agent
- **Task:** drafting a reply to a customer's question
- **Output:** a draft reply for the agent
- **Measurable quality threshold:** a share of drafts, agreed on by the team, that agents accept without rewriting

The fourth part is the one that the guide qualifies: the threshold has to be measurable. A statement such as "the drafts should be good" would not meet that description.

The company would also build the guide's lightweight total cost of ownership model, which is meant to be put together before the pilot.

As the company works through the seven considerations, it meets the same pair of items at the end of each one. Its cross-functional team has "work out" questions to answer, and its CIO or business leader has ownership decisions to make before the program advances.